Alongside the official client, a freight invoice parser carries a second, hand-rolled HTTP layer. It exists for one reason: the team needed to send a body field and read a response field that the typed Java classes didn't list.

That second layer can be retired. The Anthropic Java SDK is typed for the documented Claude API, but it also works with parts that are undocumented or not yet supported. Three methods cover outgoing requests, one per location: `putAdditionalHeader` sets an extra header, `putAdditionalQueryParam` sets an extra query parameter, and `putAdditionalBodyProperty` sets an extra property in the request body. For incoming data, `_additionalProperties()` gives access to response properties that the SDK's types don't describe.

For the invoice parser, the custom body field moves to `putAdditionalBodyProperty` and the extra response field is read through `_additionalProperties()`, leaving one client to maintain.